While porting a shell script to Go, Ingrid finds a hand-written POST to a per-user link endpoint of Anthropic's API, a path ending in `/action_urls`. She scans the methods directly on `client.Beta.UserProfiles` and sees only one that creates a URL, `NewEnrollmentURL`, which calls a different endpoint.

The method she needs is one level deeper in the Anthropic Go SDK. `client.Beta.UserProfiles.ActionURLs.New`, a beta method, creates an action URL for a user profile by sending POST /v1/user_profiles/{user_profile_id}/action_urls.

```go
// params is an anthropic.BetaUserProfileActionURLNewParams
action, err := client.Beta.UserProfiles.ActionURLs.New(ctx, userProfileID, params)
if err != nil {
	return err
}
```

It takes the context, the ID of the user profile and an `anthropic.BetaUserProfileActionURLNewParams` value, and it returns `*anthropic.BetaUserProfileActionURL`. `New` is the method that the `ActionURLs` group offers, and it replaces her raw HTTP request.